A warehouse-scheduling agent inserts `role: "system"` messages into its history and sometimes sends two user messages back to back. When the Claude API reports "The block is bound to a different conversation," the developer looks up the position it names and can't match it to the right thinking block in her array.

The error, raised when a thinking block fails the prefix check, counts messages differently from her code. A `role: "system"` message, or a second consecutive message of the same role, counts as part of the message before it. The named position can therefore be lower than her array index.

When she fixes such a history by hand, she should remove every `thinking` and `redacted_thinking` block, keep everything else, and resend.

The `path` of an `input_transformations` entry works differently: it counts every message separately.